Archive a Memory Store is an operation in the beta Memory Stores API of Claude Managed Agents for Amazon Bedrock. It is a POST request to the store's path with `/archive` appended. Archiving has its own endpoint and is separate from deletion, which uses the DELETE method on the store's path with no suffix.

```
POST   /anthropic/v1/memory_stores/{memory_store_id}/archive    # archive
DELETE /anthropic/v1/memory_stores/{memory_store_id}            # delete
```